**Batch action or single call: one loop handles both**

A batch action, in the Claude API's browser use tool (`browser_toolset_20260801`), is several `tool_use` blocks in one assistant turn, for example `left_click`, then `type`, then `key`. Other turns hold just one block. Your executor, the code that drives the browser, should iterate over all of `response.content` without assuming a count, and it should run the calls sequentially in the order they appear. Order matters because later calls usually depend on earlier ones.